**Honest tradeoff question: let Anthropic route refused requests, or name the backup models myself?**

It depends on how much control you need over server-side fallback, the Claude API beta that retries a classifier refusal on another model.

With `fallbacks: "default"`, the category of the refusal picks a single model. Anthropic defines that routing for each requested model and may change it. There's no entry to hold settings, so you can't tune the attempt.

A list gives you up to three named models, tried in your order, and each entry can hold its own settings. Choose it when the model or its configuration matters to you.

Your beta header limits the choice too. `"default"` needs `server-side-fallback-2026-07-01` and returns a 400 error under `server-side-fallback-2026-06-01`. Lists are accepted under both.